A summary can stand in for the full message history of a run managed by the beta tool runner in Anthropic's Go SDK for the Claude API. Two things make it happen. The beta value `anthropic.AnthropicBetaCompact2026_09_04` goes into `Betas`, and the program calls this method on its runner:

```go
CompactBeforeNextTurn(anthropic.BetaCompactionConfigUnionParam{})
```

The history is then replaced by the summary.